**Q: Google-managed Claude on Google Cloud, and we have no Anthropic account team. Who gives us Enterprise Frontier Safeguards?**

Contact the Anthropic sales team at https://claude.com/contact-sales. On Claude Models on Google Cloud (Google managed), access to Enterprise Frontier Safeguards (EFS, currently in beta) normally comes through a company's Anthropic account team, and sales is the contact for companies that don't have one. Read up on how EFS works on that platform before reaching out.

The route changes with the platform. If your company also uses Claude on Amazon Bedrock, EFS access there comes through AWS.